**Q: What's the full set of parameters for server-side compaction with caching on? I'd like a working Python call with the default trigger.**

The Claude Cookbook's pattern for the Claude API passes two beta names, the compaction edit and a cache setting to `client.beta.messages.create`:

```python
import anthropic

client = anthropic.Anthropic()
response = client.beta.messages.create(
    model=MODEL,  # your model ID
    max_tokens=2048,
    tools=TOOLS,
    messages=messages,
    betas=["context-management-2025-06-27", "compact-2026-01-12"],
    context_management={"edits": [{"type": "compact_20260112"}]},
    cache_control={"type": "ephemeral"},
)
```

Compaction means the API summarizes older turns in place once the history grows past a token trigger. Because this edit sets no trigger, it uses the default of 150K input tokens. The `cache_control` argument keeps prompt caching on throughout the loop. Watch the spelling difference: the beta name uses hyphens (`compact-2026-01-12`), while the edit type uses an underscore (`compact_20260112`).